**I sent `"enabled_events": []` to unsubscribe my organization webhook from everything. Events still arrive. Why?**

An empty list doesn't clear anything. In the Claude API's organization webhooks beta, an update with an empty `enabled_events` leaves the endpoint with the event types it already had. To halt deliveries, send `"state": "disabled"` or delete the endpoint.

A non-empty list works as a full replacement, not a merge. Suppose you send this to `POST /v1/organizations/webhooks/{webhook_endpoint_id}`:

```json
{"enabled_events": ["external_key.failed"]}
```

The endpoint then receives only `external_key.failed`, whatever it was subscribed to before. When adding an event type, include the existing types you want to keep in the same list.